"Which `using` line is missing?" asks an engineer on a podcast-transcript search tool after pasting several tracing snippets into one C# file. The editor underlines `OpenTelemetryContentMode`, `ActivitySource` and `TraceContextPropagator` as unknown types.

OpenTelemetry tracing code for the Anthropic C# SDK draws on six namespaces:

```csharp
using Anthropic;
using Anthropic.Core;                      // OpenTelemetryContentMode
using System.Diagnostics;                  // ActivitySource, Activity
using OpenTelemetry;
using OpenTelemetry.Context.Propagation;   // TraceContextPropagator, PropagationContext
using OpenTelemetry.Trace;
```

Each underlined name maps to one of these lines. `OpenTelemetryContentMode`, used when setting the client's content mode, comes from `Anthropic.Core`. `ActivitySource` and `Activity`, which create and represent the application's own spans, come from `System.Diagnostics`. `TraceContextPropagator` and `PropagationContext`, which inject trace context into request headers when the Claude API is called without the SDK, come from `OpenTelemetry.Context.Propagation`. The remaining three namespaces are `Anthropic`, `OpenTelemetry` and `OpenTelemetry.Trace`.